Production pipelines and internal tools kept under version control are built and maintained, in life sciences organizations, by scientific computing, biostatistics programming and platform groups. Anthropic's Claude Science product guide matches these groups with a surface for agentic software engineering inside a repository, used from the terminal or an integrated development environment (IDE). That surface is Claude Code, the command-line interface Anthropic offers to software engineering teams.